First block or last block: the choice matters when Claude API structured outputs run together with server tools such as web search. The schema-shaped JSON is in the final `text` block once the response ends with `end_turn`, and its fields should be fetched by name because their order is not fixed. In the Python and TypeScript SDKs, `messages.parse()` takes the opening `text` block instead. For requests with server tools, the method to call is therefore `messages.create()`.